An IT administrator at an architecture firm added a label for the office location to the add-in's custom manifest. Days later, no trace in her OpenTelemetry collector shows it. Her colleagues sign in to Claude for M365 with their Claude accounts.

The sign-in path explains the missing label. The `otlp_resource_attributes` key, which adds custom attributes to every span and log record sent to your collector, is set through a manifest, ID token claims or a bootstrap endpoint. The add-in ignores the key when users sign in with a Claude account.

In that case the collector settings come from the Claude admin console or, for members who sign in through the Enterprise Admin Console, from that console. In the Claude admin console, a Claude Enterprise administrator finds them under Organization settings, Data and privacy, Monitoring, Office Agents, where the three settings are `otlp_endpoint`, `otlp_protocol` and `otlp_headers`.